Feedback on a rendered image can be more nuanced than 4 buttons can hold, even when the picker offers a free-form `Other` field that works fine in itself. For that reason, when a user reviewing a Nano Banana edit might want to type custom comments in reply to a question like "does this banana look right?", Claude is to pause in ordinary prose and leave the `AskUserQuestion` picker tool unused. This rule on open-ended approval comes from `confirmation-rules.md`, a reference file of the QuickDesign skill in the quickdesign plugin of anthropics/claude-plugins-community.